A call to the Claude API from Python can fail because no connection could be made, or because the API answered with a 4xx or 5xx error response. The Anthropic Python SDK signals either failure by raising an exception, and in both cases the exception belongs to a subclass of `anthropic.APIError`. One handler, `except anthropic.APIError`, therefore catches connection failures and error responses alike. `APIConnectionError` and `APIStatusError` are two of those subclasses.